**Why `env` values are blank in the MCP Inspector's `mcp.json`**

After you save a stdio server entry in the MCP Inspector, its `env` block in `mcp.json` still lists the keys, but the values are empty:

```json
"env": { "API_KEY": "" }
```

Nothing was lost: the real values went to the Inspector's secret store. That same store also receives the access, refresh and identity provider (IdP) session tokens obtained through OAuth, every server's OAuth client secret, and the enterprise IdP client secret that comes from Client Settings.